**Q: I'm new to Claude Slides and nervous about hitting Escape after typing in a text box. Won't that throw away what I wrote?**

Your change is kept. In Claude Slides, Claude's presentation editor, Escape is one of the two ways to finish editing text, and Tab is the other. The full sequence from the keyboard: move to the text box, press Return (Enter on Windows), type, then press Escape or Tab. The cursor starts at the end of the existing text.

Tables behave differently. While you're editing a table, Tab and Return move between cells instead of finishing. To finish editing the table, press Escape or Cmd+Return on Mac, or Escape or Ctrl+Enter on Windows.